A user asks, "How many bugs did engineers fix this year?", and a report has already been split into pieces of text called chunks. Before Claude receives a prompt, the application has to decide which pieces relate to that question so it can include them next to the question. Making that decision means searching every chunk for related content. In retrieval-augmented generation (RAG), this search for the most relevant chunks comes right after chunk extraction.